**Calling Get Eligibility List with curl**

Get Eligibility List is the beta Claude API endpoint that reads one version of an eligibility list, and only platforms that Anthropic has approved for this can call it. The curl request below goes to `api.anthropic.com`, takes the version's `elst_...` ID from `$ELIGIBILITY_LIST_ID`, and passes the API key as a Bearer token.

```bash
curl https://api.anthropic.com/v1/user_profiles/eligibility_lists/$ELIGIBILITY_LIST_ID \
    -H 'anthropic-version: 2026-10-21' \
    -H 'anthropic-beta: platform-efs-attestation-2026-11-05' \
    -H "Authorization: Bearer $ANTHROPIC_API_KEY"
```